**A blank field in the project proposal**

A freelance developer is quoting a job for a ski resort: a guest assistant that answers questions about lifts, rentals and lessons. The proposal template has a line for "AI model", and he does not want to fill it in arbitrarily.

Three questions come before choosing a Claude model:

1. **Capabilities:** which features and capabilities does the application need?
2. **Speed:** how quickly must the model respond?
3. **Cost:** what is the budget, covering development as well as production usage?

He takes these to the client. Guests ask simple questions, expect near-instant replies on their phones, and the resort's budget has to cover both the build and a busy winter season. Those answers point toward starting with Claude Haiku 5.5, the choice for the lowest latency and price, and testing it on real guest questions.